# How to plan a Claude Code rollout on Microsoft Foundry

Microsoft Foundry is an Anthropic-operated provider for Claude Code. These steps establish what developers will have once they use it.

1. **Select the provider.** Set the environment variable `CLAUDE_CODE_USE_FOUNDRY`.

2. **Count on the common feature set.** Foundry has the features that work on every provider: the CLI, the Agent SDK, the VS Code and JetBrains extensions, subagents, hooks, commands, skills, CLAUDE.md memory, plugins, MCP servers, checkpoints, sandboxing, Workflows, OpenTelemetry metrics, and the managed settings file. MCP servers, subagents, and commands differ in some details by provider.

3. **Check where your deployment is hosted.** One of those MCP differences can apply here. Tool search isn't supported on Foundry deployments hosted on Azure.

4. **Match the Claude Code version to the model for auto mode.** On Foundry, auto mode with Opus 4.6 or Sonnet 4.6 requires Claude Code v2.1.328 or later, and with Haiku 5.5 it requires v2.1.293 or later. Amazon Bedrock and Google Cloud (Google managed) carry the same conditions.

5. **Label Code Mode as experimental.** It is available on Foundry, as on every other provider, but it is experimental and requirements apply.

6. **Leave Channels out of the plan.** Channels work only with a Claude subscription or the Anthropic Console. Foundry does not support them even though Anthropic operates it, and neither do Amazon Bedrock, Claude Platform on AWS, or the two Google Cloud offerings.